**Q: My bare `pip install` was refused while setting up the single-agent-loop-kit support-desk example on Homebrew's Python. Is that why the runbook uses a virtual environment?**

Yes, that is the stated reason. The support-desk runbook in anthropics/single-agent-loop-kit notes that Homebrew's Python and most recent Linux system Pythons refuse a bare `pip install`, so it installs the Anthropic SDK inside a virtual environment:

```bash
python3 -m venv .venv
source .venv/bin/activate
pip install anthropic
```

The first command creates the environment in `.venv`, the second activates it, and the third installs the SDK there. The runbook later has you start Claude Code from the same terminal, so that the eval runs Claude Code launches can see this environment.